An events company keeps a pick list of event names for labeling its Claude projects, and a script adds each new conference as it's booked. Finished events were never cleared out. This week the script fails with `400` when it adds another name.

The pick list is a tag key's list of values, part of project tags in the Claude Admin API (beta header `ce-project-tags-2026-10-09`, since the feature is in beta). The code in `error.details.error_code` is `too_many_listed_tag_values`, which means the list is at its limit on active values.

The limit concerns active values, and an owner can archive values in claude.ai. The developer asks an owner of the organization to archive the names of past events there, then runs the script again to add the new conference.